Failing turns in the Claude tab of Claude Desktop can come from a company proxy that sits between the app and Claude Models on Google Cloud (Anthropic managed). Starting with version 19.39161.1, **Manual** mode sessions send requests that ask the provider to check shell commands and sub-agents, and a proxy that rejects those requests can break the turn. No Claude Desktop setting disables the check, so configure the proxy to forward every request without modification. The feature involved is the Manual mode shell command review.